A script that announces "Build #123 completed successfully", a job that automates messages which must appear as sent by a specific user, or any program that only sends simple text: none of these needs buttons or forms. For such cases, where no interactive components are required, the API Selection Guide in the Zoom Plugin's team-chat skill points developers to the Zoom Team Chat API.